**GA on the newest models yet?**

*Assuming webhooks have graduated for the latest releases. If I switch my agent to `claude-opus-5-6`, am I off beta?*

Switching models changes nothing here. Webhooks, the notifications that Claude Managed Agents delivers to your HTTPS endpoint on major state changes such as `session.status_idled`, carry beta status on every model. That is as true for `claude-opus-5-6` as for `claude-sonnet-4-6` or `claude-haiku-4-5-20251001`, and there is no model for which webhooks have reached general availability. Pick the model that suits your agent's work, and treat the webhook feature as beta either way. It goes with the beta header `managed-agents-2026-04-01`, whichever model the agent runs.